A junior attorney at a logistics company has collected the contract, the dates and the amount owed by a carrier that broke its agreement. His supervisor asks what else he has thought through before anyone drafts a word, and he has no list.

The `/demand-intake` skill in Anthropic's claude-for-legal litigation-legal plugin supplies one. After its eight core questions, it has a strategic block of six topics, numbered 9 to 14 and asked when a demand is material or the user passes `--full`:

9. Leverage and BATNA (a party's best alternative)
10. Downside tolerance
11. Tone posture
12. Settlement-communication posture
13. Privilege filters
14. Admission and accord-and-satisfaction risk

His breach notice has the type `breach-cure`, which triggers the block. The skill's reasoning is that drafting is downstream, and the value lies in forcing the questions a careless letter skips.